A quick way to see whether yesterday's test call on the Claude API was attributed to the intended end customer is to inspect that single request and look for a **User profile** value, which is shown when the request carried a user profile ID. This works only for Messages API requests from the last 30 days. Batch, Claude Code, Claude Agent SDK and Claude Managed Agents requests can't be checked this way. The place to look is the **Logs** page of the Claude Console.